**Half our suite uses `respx`, the other half hands a fake transport to the client. Do both halves need the same treatment for `anthropic` Python SDK 1.x?**

They differ. SDK 1.x runs on `httpx2`, a fork of `httpx` with the same classes and behaviour. Transport-level fakes patch nothing, so changing their imports from `httpx` to `httpx2` is the whole job:

```python
import httpx2

def handler(request: httpx2.Request) -> httpx2.Response:
    ...

http_client = httpx2.Client(transport=httpx2.MockTransport(handler))
```

The handler takes an `httpx2.Request` and returns an `httpx2.Response`.

The `respx` half is another matter. `respx` stubs HTTP by patching `httpx`, so it silently misses the SDK's requests until `httpx2.alias_httpx()` runs ahead of it, which under pytest means loading that call from an early plugin.